**Which Scalable Capital plugin tools pull account and portfolio data?**

The Scalable Capital plugin for Claude lists several tools in that area. For the account as a whole there are get_account_profile and get_wealth_overview. At the portfolio level, the plugin has list_accessible_portfolios, get_portfolio_overview, get_portfolio_holdings and get_portfolio_cash_breakdown. For transactions it includes get_transaction_details. These line up with what the plugin's listing says you can review after connecting: your Scalable portfolios, holdings, performance, cash and transactions. Claude gets access to this account information once you have authorised the connection to your Scalable account.